Amazon Bedrock is the only platform where Claude Fable 5.2 doesn't reject a `tools` entry of type `computer_20251124`. Everywhere else, the Claude API included, such a request returns a 400 error. This differs from Claude Fable 5, where the same computer use tool is accepted together with its beta header. Developers who bring computer use to Claude Fable 5.2 replace that entry by declaring the toolset named `computer_toolset_20260801`.